A colleague hands a Go developer the address of an MCP server holding a podcast network's episode tools and says, "point Claude at this". The developer has a URL and needs to know how the request describes the server.

The MCP Connector (beta) on the Claude API declares servers in the `MCPServers` field. In the Anthropic Go SDK each entry is an `anthropic.BetaRequestMCPServerURLDefinitionParam` with a URL and a name:

```go
MCPServers: []anthropic.BetaRequestMCPServerURLDefinitionParam{
    {URL: "https://mcp.example.com/mcp", Name: "my-server"},
},
```

`URL` is the server's address. `Name` is the label that the rest of the request uses: `Tools` must also hold a `BetaMCPToolsetParam` with `MCPServerName: "my-server"`. The request goes through `client.Beta.Messages.New` with `anthropic.BetaMessageNewParams`, and `Betas` includes `anthropic.AnthropicBetaMCPClient2025_11_20`.